Teams outside a code modernization often have backlogs and approval processes of their own, so talks with them should begin as soon as the requirements are known. That is frequently while the first three steps, which define the target, the certificate of required conditions, and the review policy, are still in progress. The host comes from platform or infrastructure, test capacity from QA or release engineering, and approvals from security and compliance. Anthropic's "How to prepare for AI-driven code modernization projects" covers this coordination under Step 4, putting the prerequisites in place.